**Q: The error ends with `web_search is turned off`, and I can't start a session. My agent doesn't even need search. Quickest fix?**

Disable the tool on the agent. In the agent's entry for that tool, set:

```json
"enabled": false
```

A self-hosted Claude Managed Agents server compares each agent with its `web_tools` settings. While the two disagree, it returns a `400` error for both saving the agent and starting a session with it. A message that ends with a phrase like `web_search is turned off` means that the agent asks for a web tool that the server has switched off. If you did need search, the other fix would be to turn on web tools on the server.